**Server-managed settings for Claude Code on Microsoft Foundry: possible?**

No. Server-managed settings, one of Claude Code's organization-level controls, come with a Claude subscription on the Team and Enterprise plans, where people sign in with claude.ai accounts. Pro, Max, and Ultra don't include them.

None of the cloud providers offer them: Microsoft Foundry, Amazon Bedrock, Claude Platform on AWS, Google Cloud (Anthropic managed), and Google Cloud (Google managed) are all excluded. Settings configured this way in a claude.ai Team or Enterprise organization also don't reach a session that authenticates with an Anthropic Console API key. The managed settings file is a separate feature, and it works on every provider, Foundry included.